**Q: Claude Tag needs to reach a host from one of our Slack channels, and there's no key or login involved. Where do I allow that?**

Add the host as a domain, which is the Claude Tag option for reaching a host without a credential. At `claude.ai/admin-settings/claude-tag`, open the **Channels** tab under **Claude's access** and go to that channel's page. Select **Add** under **Claude's access**, then choose **Domain**. It is in the same menu as **Connector**, **Repository**, **Plugin**, and **Skill**. The **Domain** choice is also available on a workspace's page and on the **Slack** page, which covers every connected workspace and channel, so use the page for the place where Claude should reach the host.